`SUBAGENT_REQUIRES`, the Python dict in Anthropic's Agent SDK workshop (anthropics/agent-sdk-workshop) that maps sub-agent names to the tool categories they need, drives a warning in the workshop runner. If categories are listed for a sub-agent and someone enables that sub-agent without those categories, the runner prints a warning. The warning is non-fatal and serves only as a heads-up.